**Q: Got a PDF that relates to my spreadsheet. Can Claude read both?**

Yes. In Anthropic's Claude for Microsoft 365, you can drop a PDF or a doc into any sidebar, which is the panel where you talk to Claude inside Excel, PowerPoint, Word, or Outlook. Claude reads the dropped document alongside the file you have open, so a PDF dropped into the Excel sidebar is read together with your workbook. Claude also references that document in the other apps, so it remains part of the conversation when you move from Excel to Word, PowerPoint, or Outlook.